**Q: Old and new outputs never match byte for byte, and the exception messages are worded differently. What is modernize-verify allowed to ignore?**

Only what legitimately varies. The Code Modernization plugin's `modernize-verify` command tells Claude to mask such parts, which excludes them from the comparison, and to say why each mask is there. One regex is preferred over a list of byte ranges.

Text that a runtime generates, such as an exception message, is not treated as product output, so Claude prints only its class or masks it. Any other difference between the legacy and the new output is a finding. Claude must report it and must never hand-edit an output to remove it.